Offering zero data retention (ZDR) to end customers means extending ZDR to the customers of a company that builds on Claude. It is intended for companies that run those customers' requests on Claude models that require data retention. Availability is limited in two ways: only some companies can offer it, and only on certain models. For promptable offerings there are two obligations, and neither replaces the other. The company must accept terms, and it must check which of its end customers are eligible.